The write-spec skill, found in Anthropic's product-management plugin, recommends a trade-off rule as a guard against scope creep, the gradual expansion of a project beyond its spec. Under the rule, any scope addition must come with either a scope removal or a timeline extension. It addresses a pattern that the skill counts as a sign of creep, in which stakeholders add requirements without removing anything.